`mcp__*` tools have their whole input, keys included, tested by Claude Code's privacy mod for the signed-in account's email address together with a word that declares who is calling. One exception depends on the tool's full name: if it includes `mail`, `message`, `draft` or `event`, the words `sec.gov` and `browse-edgar` don't count, since a link in a message isn't a request to the site. The call made by a settings `mcp_tool` hook itself passes.